**I'm new to this and have to present the plan to our committee. What will the first part of the Modernization Brief show them?**

The brief written by the code-modernization plugin's modernize-brief command opens with two parts. First comes the Objective, a single paragraph that says from what, to what, and why now. Next is the Target Architecture. It contains a Mermaid C4 Container diagram of the end state, and that diagram names every service, data store and integration. Below the diagram is a table that maps each legacy component to its target component or components. You will find both at the top of `analysis/$system/MODERNIZATION_BRIEF.md`, where `$system` is the name of your system.